**Letting a pipeline manage organization resources with Terraform**

*Our CI authenticates to the Claude API through Workload Identity Federation. What does it need before the Anthropic Terraform provider can manage organization-level things like workspaces?*

The federation profile has to rely on a rule that meets two conditions. First, the federation rule must grant the `org:admin` scope. Second, it must target a service account whose `organization_role` is `admin`. The default role, `developer`, isn't enough, even when the rule grants `org:admin`, because a token gets only what both the scope and the role allow.

Create the `org:admin` rule in the Claude Console. A profile that uses it can then manage organization resources, within the permissions and constraints that apply to federation.